Looking for the Go type behind one of Anthropic's own tools is easier once the naming rule is known. The Anthropic Go SDK puts the tool's version into the struct name itself and closes the name with `Param`. Someone who wants web fetch therefore reaches for `WebFetchTool20260318Param`, and someone who wants the memory tool reaches for `MemoryTool20250818Param`. The digits differ from tool to tool, so copy each name exactly.

```go
var webFetch anthropic.WebFetchTool20260318Param
var memoryTool anthropic.MemoryTool20250818Param
```